**Telling how a skill was triggered in Claude Code telemetry**

Teams that collect OpenTelemetry data from Claude Code can sort skill activations by trigger, using the values `"nested-skill"`, `"claude-proactive"` and `"user-slash"`. These values arrived on May 1, 2026 with Claude Code 2.1.126, the release that also started reporting user-typed slash commands through the same event. They appear in the `invocation_trigger` attribute of the `claude_code.skill_activated` event.